Before sending the first message in a Claude Code session in Claude Desktop, you choose where Claude runs, and the keyboard can do it. While the new session screen is showing in the current layout of the Code tab, hold Cmd and Option on a Mac (Alt on Windows or Linux) and press a digit from 1 to 9 to pick an environment. Pressing 0 with the same modifiers brings up the dialog called **New environment**.